**Q: New to the `ant` CLI. How do I add a second login for another workspace, and can I avoid clicking through the browser chooser?**

Log in under a new name. `ant`, Anthropic's command-line tool for the Claude API, stores each login as a named profile, and `ant auth login --profile <name>` creates that profile if it doesn't exist yet. The browser then shows a picker for the organization and workspace.

If you already know the workspace ID, add `--workspace-id`. The profile is bound directly to that workspace and the picker is skipped.

```sh
# choose organization and workspace in the browser
ant auth login --profile <name>

# bind directly, no picker
ant auth login --profile <name> --workspace-id wrkspc_01...
```

Replace `wrkspc_01...` with your full workspace ID.